A head of product at a software company has teams writing intent.md files, the documents that capture what a change should achieve along with its business context and requirements. She wonders whether these files deserve their own separate home in git, apart from the code.

Anthropic's AI-native SDLC playbook, a blueprint for a software development lifecycle in which AI supports every stage from plan to maintain, suggests a dedicated intent repo only when intent spans many repos. Anthropic's follow-up article, "The path to an AI-native SDLC: where and how to start" (December 17, 2026), repeats this point when discussing changes that cross several services and teams. That article's most mature planning stage instead merges intent.md into the feature branch for Claude Code to reference. If her intents do not span many repos, the playbook does not suggest a separate one.